An average performance gain of 11 percent and a 24 percent drop in input tokens: those figures come from agentic search benchmarks that include BrowseComp and DeepSearchQA, where multistep web research and complex information retrieval are evaluated. The baseline was basic search tools. The addition that produced the change was programmatic tool calling, the Claude API feature that has Claude invoke tools from code it runs in a code execution container.